Every Monday, a developer at a bike-share operator reruns her setup script because someone over the weekend has rewritten Claude's instructions in the dispatch channel. She has pinned a "please don't touch the settings" note in Slack, and it is ignored.

Her case matches both reasons to use Claude Tag read-only mode, an organization setting that limits manual changes to Claude Tag in claude.ai and Slack. The first reason is wanting changes to Claude's settings to go through a pipeline, that is, scripts or Terraform configuration calling the Claude Tag API. The second is finding that people's edits undo what the pipeline set.

An organization owner switches on **API / Terraform read-only mode** in claude.ai. Some exceptions remain, such as editing a Claude Tag Bundle's contents. The Claude Tag API is a beta for Claude Enterprise organizations only.